Ngozi supports a newsroom research assistant built on Claude. The usage log already records tokens, but her editor wants to see how many requests went to tools that run on the server side as well.

The count sits in the same place as the token figures. In the Claude Messages API, `MessageDeltaUsage` is the object that reports cumulative input, cache and output token counts, and it also has a field named `server_tool_use`, which gives the number of server tool requests:

```
server_tool_use: ServerToolUsage or null
```

The value is either a `ServerToolUsage` object or null. Ngozi extends her logger to read `server_tool_use` alongside `input_tokens` and `output_tokens`, and she checks for null first so that the logger does not try to read from an object that is absent.